# Readiness checklist for a Microsoft Purview label rule in Inference hooks

Use this list before relying on a sensitivity label (MIP label) rule in an AI security server, the endpoint that returns allow or deny verdicts for Inference hooks. It applies to Claude Enterprise organizations using file checks, which are in beta. A file frame is what the server receives for each covered upload.

**Answer handling**

- [ ] The rule reads `file.sensitivity_labels.type` in every file frame.
- [ ] It recognizes all four answers: `found`, `unreadable`, `not_applicable` and `not_checked`.
- [ ] A verdict is written down for `not_checked` and for `unreadable`. The choice is the organization's policy, but the rule must make one.
- [ ] Any unfamiliar value is handled as `not_checked`.

**Matching on `found`**

- [ ] Each `label_id` in `labels`, which holds up to 16 entries, is compared with the GUIDs of the blocked labels, and a match produces a deny.
- [ ] Every sublabel has its own GUID on the blocked list. A file names only the label applied to it, so listing just the parent label misses sublabeled files.
- [ ] An empty `labels` list goes to the policy for unlabeled files.
- [ ] No match isn't treated as proof. The list can be empty or incomplete, so the file may still carry one of the organization's labels.

**Expectations and testing**

- [ ] The rule has been tested with files that the organization itself labeled.
- [ ] No file is allowed solely because no label was found.
- [ ] The people who own the rule know its limit. A label is just text inside the file, which anyone with edit access can alter or remove. The rule stops accidental uploads, and a member intent on bypassing it can do so.